**Measuring the quality of a graph built with Claude**

To judge what `claude-haiku-5-5` extracted, the Claude Cookbook's knowledge graph guide compares predictions with hand-made labels. Precision is the share of predicted names that are in the labels, and recall is the share of labeled names that were predicted. A literal comparison would treat "the Moon" and "Moon" as different, so names are first lowercased and mapped to the labeled spelling. The labels cover only two articles and live in `data/sample_triples.json`. The spelling map, loaded in Python as `ALIASES`, is `data/alias_map.json`.

```python
def norm(name: str) -> str:
    lower = name.lower().strip()
    return ALIASES.get(lower, lower)
```